**Q: Our agent starts fine with a couple of plugins, but on Windows it fails to launch once we load a lot of them. We use the Claude Agent SDK for TypeScript. Is there a fix other than dropping plugins?**

Set `pluginDelivery: 'initialize'`, which version 0.3.261 of the Claude Agent SDK for TypeScript added:

```ts
pluginDelivery: 'initialize'
```

With this setting, the `plugins` you configure are sent over stdin. The launch command line then no longer grows with the number of plugins, and the release reported this as the fix for Windows start failures with many plugins. You need 0.3.261 or a later version for the setting to exist, so check your installed version first.